**Q: While streaming from the Claude Messages API, my UI only ends up showing the last few words of the thinking. I replace the displayed text on every thinking event. What am I doing wrong?**

Append instead of replacing. Each `thinking_delta`, which arrives as the `delta` of a `content_block_delta` event, holds incremental `thinking` text for its content block, not the full text so far. To get the block's complete `thinking` value, concatenate the `thinking` strings from successive `thinking_delta` events.

This Python loops over parsed JSON events and keeps one string per block `index`:

```python
thinking = {}
for event in events:
    if event["type"] == "content_block_delta":
        delta = event["delta"]
        if delta["type"] == "thinking_delta":
            i = event["index"]
            thinking[i] = thinking.get(i, "") + delta["thinking"]
```